In a newsroom tool, editors follow a fact-checking subagent while the main agent assembles an article. The developer already streams the Claude Managed Agents session and guesses the subagent's address by analogy, appending `/events/stream` after the thread ID. The result is a 404.

The thread stream path has no `events` segment. The valid stream endpoints are:

```
GET /v1/sessions/{id}/events/stream
GET /v1/sessions/{sid}/threads/{tid}/stream
```

The first is the session-level stream, and `/events/stream` applies at that level only. The second is a thread's own stream. The guessed form, `/threads/{tid}/events/stream`, does not exist.

After the URL is corrected, the request still needs the managed-agents beta header, because thread endpoints are beta-gated. Adding the `event_deltas[]` query parameter with `agent.message` to the thread stream shows the subagent's text while it is being generated.